The on-call phone at a ski resort buzzes whenever its lift-status chatbot gets an HTTP 429 from Claude's Messages API. Most alerts concern a busy morning, but one means the month's money has run out, and the pager shows the same `rate_limit_error` for both.

The error type cannot separate them, because a rate limit and a reached spend cap share it. The field that does is `error.details.error_code`. On the Messages API, the value `enforced_spend_limit_reached` means the organization crossed the monthly spend cap of its usage tier. In Python, with the JSON response parsed into `body`:

```python
code = body["error"].get("details", {}).get("error_code")
spend_cap_reached = code == "enforced_spend_limit_reached"
```

When `spend_cap_reached` is true, the resort pages someone who can request a higher limit, since retrying fails until access resumes. Other 429s can follow the chatbot's ordinary rate-limit handling.